A team can read and respond to Safety Cases through a bucket in its own cloud account, where Anthropic can write them. Code built for the beta Safety Cases API (Compliance API) will recognize the field names there, since they follow the API's. It won't find `type` or `organization_id`, and it will meet three fields that the API lacks: `schema_version`, `derived_data_object_keys`, and `object_key` on each entry of `transcripts`. The objects in that bucket are called Safety Case files.